Appending `{"role": "system", ...}` to `messages[]` is the Claude API's cache-safe alternative to editing the system prompt during a session. It works on models that support mid-conversation system messages and requires no beta header. The cached prefix remains intact, whereas an edit to the system prompt would invalidate the prompt cache. A supporting model treats the appended message as an instruction with operator authority, not as text from the user.

```
{"role": "system", ...}
```